**Anthropic.Aws 1.0.0 (Anthropic C# SDK)**

Anthropic.Aws 1.0.0 is a release of the AWS package in the Anthropic C# SDK, published on 2026-10-21. It added support for a new API version, also named 2026-10-21. The release notes listed this addition twice, once as a feature and once as a breaking change. A C# project moving from an earlier version of the package, such as 0.7.0 from 2026-10-20, should therefore treat the step to 1.0.0 as a breaking upgrade.